Diego is designing a database table for events from his company's Claude tenant. He marked the organization column as mandatory, and the first import rejected some logins and logouts.

Records from the Compliance API's `GET /v1/compliance/activities`, such as `abuse_decision_received` and `account_deleted`, share a set of fields:

- `type` identifies the activity and which additional fields appear.
- `actor` describes who or what acted.
- `id` is the unique identifier, for example `activity_abcd1234`.
- `created_at` is the date-time when the activity occurred.
- `organization_id` and `organization_uuid` identify the associated organization.

The `organization_uuid` is null when an activity is not tied to an organization, for example login and logout events or calls to the Compliance API itself. Both organization fields are optional and nullable, so Diego allows nulls in both columns. The schema also marks `id` and `created_at` as optional.